Adding one property to a tool's `input_schema` costs a Claude API application its cached tool definitions, its cached system prompt and its cached conversation history in a single step. The cause is the prefix hierarchy that prompt caching follows, written `tools` → `system` → `messages`. Each level depends on what precedes it, so an edit invalidates its own level plus all later ones, and no level comes earlier than the tool definitions.